**Listing several alternatives in one Claude Code hook matcher**

When one Claude Code hook should respond to more than one tool, its matcher (the filter string on the hook entry) can list the names as alternatives. Two separators work for this. The pipe gives `"Edit|Write"`, and the comma gives `"Edit, Write"`. Claude Code treats both spellings the same, so a hook written either way runs when Claude uses `Edit` and when it uses `Write`, and for no other tool.